An appliance warranty agent branches on its first lookup: a covered dishwasher leads to a technician booking, and an expired plan leads to a parts price check. While testing on Claude Opus 5.6 with summarized thinking displayed, the developer sees reasoning turn up in the second response of the loop, right after the coverage record, and wonders whether something restarted.

This is interleaved thinking at work. On Claude Platform, Claude can reason about a tool result before it makes the next call or answers, and reasoning that appears partway through a loop of tool calls comes from that feature. It affects any agent whose next action depends on a tool's output.

It is part of adaptive thinking and on by default in the Messages API. The app should expect thinking blocks in any response of the loop and send each response back whole.